The Bronto connector, listed in the Claude marketplace, lets Claude health-check the monitors that already exist in a user's Bronto observability platform. The purpose of the check is to spot monitors that have silently stopped working. This sits alongside the connector's ability to create new threshold and no-data monitors, so Claude can both add monitors and examine existing ones.